To follow a contract consent through a deal, a team has to know where the contract sits on the disclosure schedule, who the other party is, whether consent is required, how far the request has got, who owns it and when it is due. Six table columns capture those points: Schedule #, Counterparty, Consent required, Status, Owner and Due. They make up the template for the consent tracking overlay, which feeds `closing-checklist` and is defined in the `material-contract-schedule` skill of the corporate-legal plugin in anthropics/claude-for-legal.